Losing the hard mental challenge of coding was a personal fear for one engineering leader who at times does competitive programming in his spare time as a fun mental exercise. The fear proved wrong, he said, because his enjoyment comes from solving problems, while the method of solving them matters less to him. That account came from Niklas Gustavsson, Chief Architect and VP of Engineering at Spotify, speaking about AI coding tools with Claude Code creator Boris Cherny of Anthropic in Office Hours, Cherny's series of talks with technical leaders.